A developer planning authentication for a new job should first look at where its requests are sent. If they go to a cloud platform's own endpoint, the job signs in with the credentials of that platform, which is why Claude Models on Google Cloud (Anthropic managed) takes Google Cloud credentials. If they go straight to the Claude API, the job can swap identity-provider tokens for short-lived Anthropic tokens, and the setup steps that apply are those of Workload Identity Federation.